Will a workspace created next month send its OpenTelemetry spans to an existing destination? That depends on coverage, because the Claude API delivers spans to all enabled destinations covering the workspace in which a request or session runs. A destination set to **All** includes new workspaces as well as the Default Workspace. One set to **All except** does too, apart from those you excluded. With **Selected**, only your chosen workspaces count. These are the values of the **Workspaces** setting, picked while adding the destination.